**Document tabs and Claude for Google Workspace**

Claude for Google Workspace, the beta Claude sidebar for Google Docs, Sheets, and Slides, handles document tabs in Google Docs at the content level only. It can read the content of every tab in the open document and edit it. It cannot create a tab, rename a tab, or change the order of the tabs.